**We don't restrict any Google services in our organization. Which "Access to Google data" level suits the Claude Console app for Claude Models on Google Cloud (Anthropic managed)?**

**Limited** fits that case. It gives the app access only to unrestricted Google services and is meant for organizations that don't restrict any. The Google Admin console offers two other levels. **Specific Google data** lets the app request only the scopes you specify, and you must specify `openid`, `email` and `https://www.googleapis.com/auth/claude.api`. **Trusted** opens all Google services, restricted and unrestricted. Reserve **Trusted** for when you can't use either of the others: the Claude Console requests only those three scopes, but **Trusted** doesn't hold it to them.